An amateur genealogist inherited a C# tool that untangles family trees, and it gives Claude a fixed allowance of tokens for reasoning. He wants to know which models still take that allowance before changing the model name.

The allowance is a thinking budget, the Anthropic C# SDK's mode for older Claude models, assigned to `Thinking` on `MessageCreateParams`:

```csharp
MaxTokens = 16000,
Thinking = new ThinkingConfigEnabled { BudgetTokens = 4000 },
```

`BudgetTokens` has a minimum of 1024 and must be smaller than `MaxTokens`. Support then narrows with the model version. On Claude Opus 4.6 and Claude Sonnet 4.6 the budget is deprecated. On Fable / Mythos 5/5.1/5.2, Opus 4.7+ and Sonnet 5+ it is removed, and sending it returns a 400.

For Opus 4.6+, Sonnet 4.6+ or those Fable / Mythos versions, he replaces the budget with `ThinkingConfigAdaptive`, where Claude decides when and how much to think.